**The base URL ends in `/invoke`. Is that the whole endpoint, with the operation named somewhere in the body?**

No, `/invoke` is only where the base URL stops. On Claude Models on Google Cloud (Anthropic managed), you complete the address by appending the same path you would use on the Claude API. The Messages API path is `/v1/messages`, so the full URL is:

```text
https://claude.googleapis.com/v1/projects/{project}/locations/global/workspaces/{workspace}/invoke/v1/messages
```

Fill in `{project}` with your Google Cloud project ID and `{workspace}` with your workspace ID, which starts with `wrkspc_`. Seeing `v1` twice is expected: the first belongs to the project-scoped base URL, and the second is part of the Claude API path. The request body stays as it is on the Claude API.